# The submit-solution skill in the StockPilot workshop

StockPilot is the workshop in the `agent-decomposition` folder of the GitHub repository anthropics/cwc-workshops, listed in its README as Workshop W5 of Code with Claude 2026. Attendees inherit an inventory-management agent for an outdoor-gear retailer and decompose it using Skills, code execution and one well-placed subagent. Their edited version lives in `agents/starter/agent.py`. The README marks the folder as workshop material that is not maintained.

When the work is finished, a skill named submit-solution handles the hand-in. It is defined in `agent-decomposition/.claude/skills/submit-solution/SKILL.md`, a file of instructions for Claude to follow. The skill guides an attendee through committing the starter-agent decomposition and opening a pull request (PR) that carries both the solution and the attendee's feedback on the workshop.

The skill's description names its triggers. It is meant to be invoked when the user says "submit", "I'm done" or "open a PR", and also when the user asks how to share their solution.

According to the skill, the PR does two jobs. Facilitators use it to see which approaches people took, and its description doubles as the feedback form for the workshop.

The procedure runs in five steps:

1. Ask the attendee about their experience.
2. Show them what they are submitting.
3. Commit and push.
4. Open the PR with the feedback in its body.
5. Confirm.

The conversation about the attendee's experience comes before any git command, and the review of the changes comes before the commit.